A nightly export job at an insurance software vendor copies employees' cloud conversations with Claude into a data warehouse. The developer paced it against the one Compliance API rate limit that she knew about, yet she still sees 429 Too Many Requests responses while downloading transcripts.

Her pacing misses a second constraint. The Compliance API remote session endpoints for Claude Enterprise organizations, `GET /v1/compliance/apps/sessions/remote` and `GET /v1/compliance/apps/sessions/remote/{session_id}/messages`, count against the shared Compliance API rate limit and also against a second request budget specific to these endpoints. Listing calls and transcript calls are both counted that way, so her scheduler has to allow for both limits.

Access is the same for the two endpoints. Each requires the `read:compliance_user_data` scope on the Compliance Access Key that makes the request.